**Q: What codebase did the first test run of the Claude Code Migration Kit port?**

A: Run 1, carried out in a sandbox on 2026-06-10, ported the Python library toml 0.10.2 to TypeScript. The library comes from PyPI under the MIT license and has 5 files, 1,425 lines and zero dependencies. Its Python test suite imports the library's internals, so the tests die with the language and could not be used to judge the TypeScript port. Step 6 of the kit's process therefore took the parity-referee path, in which a referee compares the port's behavior against the live Python original. According to the kit's RUN-NOTES.md, the feasibility calls had predicted that this path would be needed.